Autocomplete shows nothing when the developer of a recipe-scaling app types `new SystemTextBlock`. He wants to give Claude its standing instructions as separate pieces, one for tone and one for unit rules, and an attempt with an array literal was rejected by the C# compiler too.

Both problems come from how the Claude C# SDK types the system prompt. The `System` property takes `MessageCreateParamsSystem?`, a union that holds either a `string` or a `List<TextBlockParam>`. A type named `SystemTextBlockParam` does not exist; system blocks are plain `TextBlockParam` objects. The implicit conversion into the union needs the concrete `List<TextBlockParam>` type, and array literals won't convert.

```csharp
System = new List<TextBlockParam> {
    new() { Text = toneInstructions },
    new() { Text = unitRules },
},
```

When one piece of text is enough, a plain `string` can be assigned to `System` instead.